Working alone on a desktop with a single graphics card, an independent researcher wonders whether launching two prediction jobs at once would save time, and what to do while he waits. The step catalogue in Binder Gauntlet, from Anthropic's anthropics/life-sciences repository, advises running just one GPU step at a time on a one-GPU machine. The waiting time is for CPU work. While the GPU step runs, he can read results from earlier batches, run the checks of the `binder-gauntlet` skill, which need no GPU for their cheap sequence tests, and work on the report. So with a complex re-prediction batch occupying the card, he would turn to the previous round's results and start the next GPU step once that batch finishes.